An organization may want its agent to follow a standardized workflow that it has refined, to connect with databases, APIs or internal systems through specialized integrations, or to respect the best practices and compliance requirements of its industry. It may also need expertise in a domain like legal review, scientific research or financial analysis. For each of these situations, Anthropic's guide "Building effective AI agents" recommends Agent Skills, capability packages that an agent uses when needed.